Nothing is failing in a screenwriting assistant's logs, yet some long story sessions begun on Claude Fable 5.2 carry on without their earlier reasoning. The developer finds two patterns: overflow traffic routed to Claude Fable 5, and saved sessions resumed through a contractor's unrelated account.

Both lose `thinking` blocks, the entries that hold the model's reasoning.

In the first pattern, Claude Fable 5 can't read blocks from Claude Fable 5.2. When a router or fallback moves the conversation there, the API drops them, the request succeeds, and Claude Fable 5 runs without them. Expect this whenever such a switch is possible.

In the second pattern, the API drops Claude Fable 5.2 thinking blocks that a different account produced. That one is avoidable: replay each stored conversation through the account that produced it, or through an account linked to it.